**How to tell a measured gap from noise, practiced on Claude research scores**

Anthropic reported task-by-task differences with 95% intervals for its November 3, 2026 DeepResearch Bench II runs. The figures below cover the 44 tasks that all settings answered and that the judge, Claude Opus 4.6, fully graded. Claude Fable 5.2 was tested before its release. The labels `low`, `medium`, and `high` are effort levels, which trade cost for intelligence.

1. **Check whether the interval excludes zero.** Claude Opus 5.5 at `medium` (59.6%, $1.68 USD per task) led Claude Sonnet 5.5 at `high` (57.2%, $1.13 USD) by 2.4 points, 1.0 to 3.8. That gap is measurable and costs about 1.5 times as much.
2. **Treat an interval spanning zero as no demonstrated gain.** Fable 5.2 moved from 54.5% at `low` ($1.50 USD) to 55.0% at `medium` ($2.20 USD), a difference of 0.6 computed before rounding, -0.6 to 1.8. Its 0.5-point edge at `high` over Sonnet 5.5 ran from -1.2 to 2.2, at about 4.3 times the cost.
3. **Put a price next to every real gap.** Fable 5.2 at `high` (57.7%, $4.86 USD) beat its own `low` by 3.3 points (1.7 to 4.9) for about 3.2 times the spend. It trailed Opus 5.5 by 1.9 points (-3.6 to -0.2) while costing about 2.9 times as much.
4. **Test a suspected confound directly.** The harness cut search queries longer than 120 characters at the last whole word. This hit 57% to 59% of Fable 5.2's searches, 49% of Sonnet 5.5's, and 26% to 31% in the other settings. Runs on November 6 and 7, 2026 compared cutting with refusing. On 43 tasks, refusal widened the gap between Fable 5.2 at `high` and Opus 5.5 by 1.0 points (0.8 smaller to 2.8 larger), which is not a measurable change.